**Spend limit missing from Settings > Usage**

*Weekly limit shows, spend limit doesn't. Custom LLM gateway, Claude Desktop, `/api/oauth/usage` returns 200. Why?*

Inspect `extra_usage`, the object that carries the spend limit's amounts. Every one of its five fields is mandatory, and a single missing or malformed field makes Claude Desktop hide the spend limit. The fields are `is_enabled`, `monthly_limit`, `used_credits`, `utilization`, and `currency`.

```json
"extra_usage": {
  "is_enabled": true,
  "monthly_limit": 50000,
  "used_credits": 27140,
  "utilization": 54,
  "currency": "USD"
}
```

Two rules are easy to break. `is_enabled` has to be `true`, and `currency` has to be a three-letter code in capitals, so `USD` and not `usd`. Check as well that the `spend` entry in `limits` has `"is_active": true`, since that is the one spend limit the app shows.